**`--use-anthropic-git-proxy` replaces the global git config**

`--use-anthropic-git-proxy` turns on Anthropic-managed git for a Claude Code self-hosted runner, and it has a destructive side effect. With the flag set, the runner deletes and replaces the global git config of the user it runs as. It does so at startup and again before each session, and it keeps no backup. Any login or credential helper stored there is lost, while settings written by `--configure-git` survive. Run the runner as a dedicated user or in a container, never as your own user. Self-hosted environments are in public beta on Team and Enterprise plans.